**Q: Our engineers are still wiring user profile IDs into our Claude API calls. Does the zero data retention work have to wait until they ship?**

It doesn't have to wait. User profile setup includes a zero data retention (ZDR) step for organizations that offer ZDR to end customers (customers using Claude through their product or platform) in promptable offerings on certain models. That step consists of accepting terms that cover the end customers' traffic, then checking which end customers are eligible and splitting traffic into workspaces.

You can begin it before the other two steps are done. Those are creating a user profile for each end customer, with its ID sent on every request, and checking that requests carry an ID.